**Changing an agent from AWS or Google Cloud**

A team that reaches Claude through AWS or Google Cloud can still change an agent's description, system prompt or tools without calling `api.anthropic.com`. Besides the direct Claude API request, there is a separate request form for Claude Platform on AWS and another for Google Cloud (Anthropic managed), each with a different host and credentials. All three perform the same beta Managed Agents operation, `POST /v1/agents/{agent_id}`, known as Update Agent.